**Global caching for part of a custom system prompt**

Global prompt caching, which the SDK's array form already had, was extended in Claude Code 2.1.275 to system prompts supplied with `--system-prompt`. The improvement is conditional on the prompt containing a particular marker line, and what gets cached globally is the text that sits above that marker. The line to include is `__SYSTEM_PROMPT_DYNAMIC_BOUNDARY__`.